A Google Docs research memo with evidence links and clear uncertainty, synthesized from sources, is the listed output of one skill by Automations.app. The skill is among the 12 that make up Google Docs Skills - Automations.app, a plugin found in the Claude marketplace. Its name within that plugin is google-docs-research-synthesis.